**Reviewing Claude Code's changes after the fact**

Some developers would rather let a set of edits land and then read them together, either by opening the files in an editor or by running `git diff`. Stopping to approve every single edit as it's proposed gets in the way of that habit. The Claude Code permission mode meant for it is `acceptEdits`, under which file edits inside the working directory go through without a prompt in local sessions, leaving the review for afterward.